Voice mode, Claude's spoken conversation feature, suits thinking and deciding. As you surface ideas out loud, Claude follows the whole conversation and asks questions that show what you are missing, which helps when weighing a job offer, a business plan or a decision you cannot settle. It also captures thoughts before they fade. You can talk through a meeting as it comes back to you while Claude keeps track of the pieces, then ask later for the decisions and action items as text.